A real estate agent installed an add-on in Claude Desktop, and it shows up in his list as installed. When he asks Claude to use it, though, its tools are nowhere to be found.

For a desktop extension (a packaged local MCP server) in this state, the first step is to restart Claude Desktop, which refreshes the extension registry. Next he goes to Settings > Extensions and clicks the extension to review its settings. He confirms that no required field has been left empty and that any API keys or authentication credentials were entered correctly. If the extension asks for file paths and he suspects a configuration problem, he also checks that each path points to a directory that exists and that he has access to.